A tenant's dispute with her landlord settled, and the discovery date that Hana had been tracking no longer means anything. Nothing was filed for it, so marking it done would be inaccurate, but leaving it would clutter every report.

The /deadlines skill in the legal-clinic plugin (anthropics/claude-for-legal) has a separate mode for closing a deadline without completing it:

```
/deadlines --close [id]
```

Close mode is meant for deadlines that no longer apply. The skill's examples are a case that settled, a motion that was withdrawn, and a client who dropped the matter. Closing requires a `notes:` entry explaining why, so Hana records that the case settled. Her supervisor can then read the reason the date was retired.